**Looking for a fixed port and an encryption switch**

A sysadmin is cataloguing the ports that developer tools use. For the Claude Code plugin in GoLand, he wants to pin a port number and turn on TLS.

The plugin runs a local MCP (Model Context Protocol) server named `ide`, which the Claude Code CLI connects to. It listens on an ephemeral port assigned by the operating system, and the port is not configurable. Its transport is unencrypted `ws://`.

On loopback, TLS would not add protection against a local attacker: any process that could capture the traffic can also read the auth token from the lock file at `~/.claude/ide/<port>.lock`.

He can control the listening interface. With **Accept connections from all network interfaces** disabled, the server listens on `127.0.0.1` only. That setting is on by default on Windows.